Both `web_search` and `web_fetch` must be set to `enabled: true` on a Claude Managed Agents agent when its job reads live web data, for instance current prices for a competitor-pricing report. That setting is only half of the setup under `limited` networking, where the two tools reach nothing but the hosts in the environment's `allowed_hosts`. In Python, the entries of the `agent_toolset_20260401` toolset read:

```python
"configs": [
    {"name": "web_fetch", "enabled": True},
    {"name": "web_search", "enabled": True},
],
```